**I build financial models for a living. My understanding is that Claude Sheets lets you drag sliders to run scenarios and also see where a number comes from. Is that right?**

Yes, both parts are correct, and the feature is called dynamic sheets. In Claude Sheets, Anthropic's spreadsheet feature in Claude, a dynamic sheet lets you test scenarios in a model by moving sliders. It also lets you trace any number back to its formula, which helps when you want to check how a figure in a model was calculated. Anthropic listed dynamic sheets among the features users could newly use when it announced Claude Sheets' general availability.